**Q: I believe month-end-prep stops for my approval before it produces anything, and leaves individual pay out of the packet. Do I have that right?**

A: Both points are correct. The `month-end-prep` skill in Anthropic's Small Business plugin tells Claude always to pause at Step 6, the owner sign-off gate, before producing outputs. At that gate Claude presents a summary of the flags and asks whether you are ready to write the P&L summary and export the close packet. Unresolved flags must be either acknowledged or explicitly skipped. On personal data, the skill says never to reproduce per-person pay, SSNs (Social Security numbers) or bank numbers in the close package beyond the journal totals.